Daniel leads a small engineering team and tracks its AI spending. His developers have started letting Claude Code run for many turns until a condition holds, and he has two questions: where does the checking step send its requests, and is it free?

The developers are using `/goal`. Each time Claude finishes a turn, Claude Code sends the condition and the conversation so far to an evaluator model, which rules on whether the condition is met. That evaluator runs on whichever provider the session is configured for, the same one that handles the rest of the session.

It isn't free. Evaluation tokens are billed in addition to main-turn spend, meaning the cost of the turns in which Claude does the actual work. When Daniel estimates what a long goal costs, he should count the evaluations as well as the working turns.